A technician at a community theater is broadcasting a Zoom event to a wider audience and wants software to inspect the broadcast, edit it and change its state. The Zoom Meetings API calls this a webinar's live stream and gives it three operations, shown in the Zoom plugin's reference in Anthropic's knowledge-work-plugins repository:

```
GET   /webinars/{webinarId}/livestream          getWebinarLiveStreamDetails
PATCH /webinars/{webinarId}/livestream          webinarLiveStreamUpdate
PATCH /webinars/{webinarId}/livestream/status   webinarLiveStreamStatusUpdate
```

The technician reads the live stream details with the GET and updates the stream with a PATCH on the same path. Changing the stream's status is a second PATCH, sent to the longer `/livestream/status` path, so the path is what tells the two updates apart. Scopes are defined per operation, and the reference says to check the Zoom API Hub operation page for them before implementation.